**Q: New to the `cma-sandboxes` chart. How do I find out what I can configure, and will a typo in my settings just get ignored?**

A typo is caught. The `cma-sandboxes` Helm chart, which installs the self-hosted sandboxes of Claude Managed Agents on Kubernetes, includes `values.schema.json`, and that schema refuses a misspelled setting.

To see what is configurable, read the chart's `values.yaml`, which documents every setting. For a starting point, look in the chart's `examples/` directory: it has a complete settings file for each kind of cluster. A practical route is to take the example that matches your cluster, adjust it with `values.yaml` open beside it, and let the schema reject any setting name that you get wrong.